The Circleback plugin, according to its listing in the Claude plugin marketplace, lets users search across their entire conversational history from Claude Code. The listing names three purposes for such a search: finding relevant context from past meetings, reviewing action items, and recalling what was discussed with specific people or companies.